# Design note: dropping thinking versus deleting it in a Claude harness

A harness on the Claude API can lose replayed `thinking` blocks in two ways, and they are not interchangeable.

**A drop happens at the API.** With `thinking.block_binding.prefix_mismatch_behavior` set to `"drop_block"`, a block whose preceding conversation was edited is dropped and the request succeeds. The harness's stored history still contains it. Drops show up in the response's `input_transformations` only under the `thinking-binding-controls-2026-08-01` beta. Without it they are silent, and a quiet log is no proof of an unedited history.

**A deletion happens in storage.** The harness removes `thinking` and `redacted_thinking` blocks itself. Two cases call for it.

*Relocating an untrusted file.* One option for a running conversation is to move the text out of the opening message or `system` and delete all earlier thinking blocks. The strip is done a single time, between tool rounds, and is recorded.

*Removing sensitive or injected text.* This outranks keeping the reasoning. A secret, or personal data that must be deleted, comes out of `system`, `tools`, and every message and summary containing it. A compaction block with the text is deleted, and the conversation starts from the developer's own summary. An injected tool result keeps its `tool_result` block, which the `tool_use` requires, with a short note as its content; tool calls made since then are checked and undone where needed.

In the second case, deletion reaches every thinking block after the text's first appearance, or all blocks if the text was in `system` or `tools`. The reason is opacity: a block may repeat the text, and its inside cannot be read or edited. `"drop_block"` is insufficient here because those blocks would stay in the stored history.